**Q: What problems should show up in a tabular-review sample run, and what's the fix for each?**

The tabular-review skill in the corporate-legal plugin (Anthropic's claude-for-legal repository) tests its schema on 3–5 documents first and tells Claude to look for three symptoms. When most answers in a column are `unclear`, the column's prompt is ambiguous and should be rewritten. When answers in a `classify` column don't fit its fixed options, the fix is to add options or change the column to `free`, the short free-text type. When a `verbatim` column, which should return exact quotes, returns paraphrases, Claude is to reinforce that the text must be character-for-character. After the fixes, the sample is re-run and confirmed.